An application that uses the Model Context Protocol (MCP) might display progress updates but not log messages, show both in a format of its own choosing, or disregard all of them. Each of these choices is acceptable, because the feature involved, MCP logging and progress notifications, is not a requirement. Its only purpose is to improve the user experience by making long-running operations easier to follow.